**Community input on official MCP extensions**

An official extension to the Model Context Protocol (MCP), meaning one developed and recommended by MCP maintainers, benefits from a body that steers its development and collects feedback from the community. That role belongs to an associated working group or interest group. SEP-2133, the "Extensions" proposal created on 2025-01-21, used the keyword SHOULD for having one. Later changes to the protocol are not captured in that finalized document.